**Correcting a name after sharing a badge**

A learner who has already posted their Claude Academy completion badge link and then wants a different name on the badge doesn't need to redistribute anything. Renaming leaves the public verification link exactly as it was, and earlier shares remain functional. There is also no deadline for making the change. The steps are short: go to Your learning, open the badge in question, and choose "Edit name".